# Code review: a map from Sessions API endpoints to span names

A Python helper joins request logs for Managed Agents sessions to the OpenTelemetry spans that the Claude API and the Anthropic SDK emit. The first draft had four mistakes.

1. It named spans `anthropic.beta.sessions.*`. Span names leave out `beta`.
2. It mapped `POST` on the events path to `events.create`. The span is `anthropic.sessions.events.send`.
3. It used `resources.create`. Adding a resource is `anthropic.sessions.resources.add`.
4. It gave the thread stream the path `.../events/stream`, copying the session stream. The thread's path ends in `/threads/{thread_id}/stream`.

The corrected table follows. Each value is the part of the span name after `anthropic.sessions.`.

```python
S = "/v1/sessions/{session_id}"
R = S + "/resources/{resource_id}"
T = S + "/threads/{thread_id}"

METHODS = {
    ("POST", "/v1/sessions"): "create",
    ("GET", "/v1/sessions"): "list",
    ("GET", S): "retrieve",
    ("POST", S): "update",
    ("DELETE", S): "delete",
    ("POST", S + "/archive"): "archive",
    ("POST", S + "/events"): "events.send",
    ("GET", S + "/events"): "events.list",
    ("GET", S + "/events/stream"): "events.stream",
    ("POST", S + "/resources"): "resources.add",
    ("GET", S + "/resources"): "resources.list",
    ("GET", R): "resources.retrieve",
    ("POST", R): "resources.update",
    ("DELETE", R): "resources.delete",
    ("GET", S + "/threads"): "threads.list",
    ("GET", T): "threads.retrieve",
    ("POST", T + "/archive"): "threads.archive",
    ("GET", T + "/events"): "threads.events.list",
    ("GET", T + "/stream"): "threads.events.stream",
}

def span_name(method, path):
    return "anthropic.sessions." + METHODS[(method, path)]
```

The key needs the HTTP method as well as the path, because several spans share a path. `GET`, `POST` and `DELETE` on `/v1/sessions/{session_id}` are retrieve, update and delete, and a single resource's path follows the same pattern. Updates to sessions and to resources both use `POST`, as does archiving a session or a thread.